# Dispatch Dashboard or Store Locator: Two Builds with the Mapbox Connector

The Mapbox connector links Claude to Mapbox's live location data, and its Claude marketplace listing offers several things to build. Two of them, a dispatch dashboard and a store locator, both use driving time but put it to different purposes.

| | Dispatch dashboard | Store locator |
|---|---|---|
| What is on the map | Technicians and today's jobs, together on one map | Each location, with its 10-minute drive area |
| Question answered | Who can actually get to a job fastest by real drive time | Which location is closest to an address |
| How the result arrives | Each job is assigned and every route is drawn | Customers search any address |

In the dashboard, drive time decides the assignment of each job. In the locator, drive time is shown as an area around every store.

Both builds sit beside a more general item in the listing, titled "Route plans that hold up." There the listing says a user can compare real drive times, plan trips with multiple stops, and see how far they can get in a chosen number of minutes from anywhere. Comparing drive times resembles what the dashboard does, while the "how far in X minutes" question resembles the locator's drive area.

Among the tools named for the connector are `directions_tool`, `matrix_tool`, `isochrone_tool`, `map_matching_tool`, `elevation_tool`, `category_search_tool`, `category_list_tool` and `ground_location_tool`.